**Where do I start hunting for the edit that invalidates thinking?**

*I inherited a service calling Claude Haiku 5.5 through the Claude API. It throws the "bound to a different conversation" 400 and I don't know the codebase.*

Begin with the error text. This 400 means a thinking block failed preserved thinking's prefix check, typically because content before it changed, and the message can name the change.

To locate the responsible code, use Claude Code. Update it first:

```text
claude update
```

Then, in Claude Code in your code's repository, run:

```text
/claude-api preserved-thinking-migration
```

Looking by hand is also an option; the change lies before the first block that the API names. After you find it, stop making it and send an update at the end of the conversation instead.